**Writable space that disappears with the container**

Sometimes a containerized Claude Code or Agent SDK agent has to write files while it works, yet none of them need to remain afterward. The fitting storage is held in memory alone and is wiped once the container stops. Docker provides it through the `--tmpfs` flag, which creates `tmpfs` mounts, here for `/tmp` and `/workspace`:

```bash
docker run \
  --read-only \
  --tmpfs /tmp:rw,noexec,nosuid,size=100m \
  --tmpfs /workspace:rw,noexec,size=500m \
  agent-image
```